**How far back can I retrieve Claude Enterprise chats?**

*I figured the Compliance API keeps everything forever, even chats we removed through the API. Can I get one of those back?*

No. Chat, file, and project content in Claude Enterprise is kept for as long as your organization's retention policy allows, so that policy sets how far back you can reach.

A hard-deleted chat is not retrievable through the Compliance API. Chats become hard-deleted in two ways: by deletion through the Compliance API itself, or after the organization's retention window expires. This differs from a user deleting a chat in claude.ai, where the API still lists the chat with `deleted_at` populated and returns its messages without content.